**Q: Does a Python script that gives Claude tools need its API key pasted into the file, or some special tool client?**

It needs neither. A tool use program built on the Anthropic Python SDK opens with an import and a client created without arguments:

```python
import anthropic

client = anthropic.Anthropic()
```

No key appears in the code because the client reads it from the `ANTHROPIC_API_KEY` environment variable, so set that variable in the environment where the script runs. The same `client` then makes the tool use requests through `client.messages.create`: first the call that sends the `tools` array with the user message, and afterward the call that returns the tool's output in a `tool_result` block.